Recovering from a refused paging token on the local session endpoints of the Claude Platform Compliance API takes two things: the original token and the original destination. The token is the `next_page` value in the last response, copied with no changes. The destination is the same endpoint, and the same session, that handed the token out. Sending the one to the other as `page` is the fix when a 400 `invalid_request_error` says `The page parameter is not a valid cursor for this request.`